Nightly load tests of a pizza-ordering bot mark their traffic as "do not record". Claude's trace entries duly disappear for those runs, yet the bot's menu server, connected over MCP (Model Context Protocol), keeps writing thousands of its own.

Both results follow from how OpenTelemetry tracing on the Claude API treats the sampled flag in the W3C `traceparent` header. With the flag off, the API emits no span for that request. It still sends the `traceparent` to the connected MCP server, in `params._meta` of requests such as `tools/call`, and it keeps the flag as it was. The server can then tell whether to record its own spans. The developer's fix is to read the flag from that value and skip recording when it is off. This applies with the Messages API's MCP connector and the Managed Agents MCP connector.